**Change plan: adding a forward proxy to a running MCP tunnel**

An organization on Claude Enterprise has a working MCP tunnel and a Claude IP allowlist, the feature that restricts access to Claude by IP address. The network team is introducing a forward proxy with its own egress address. Only the tunnel stack's connections to Anthropic will pass through it.

1. **Add the address first.** The allowlist applies to both kinds of tunnel token, connect tokens and setup tokens. Someone with the Owner or Primary Owner role adds the forward proxy's egress address, as is required for each cluster, host, or forward proxy.
2. **Prepare the proxy.** The network team allows the stack's connections to Anthropic and sets no time or size limit on the tunnel client's connections. A closed connection ends the calls that it carries.
3. **Include the setup destination.** The `setup` component contacts `api.anthropic.com` on TCP 443 on each run with a setup token. The tunnel is already installed, but a future CA replacement uses this path again.
4. **Know when the check happens.** Anthropic compares the address with the allowlist when setup runs and when a tunnel client connects. A client that is already connected picks up an allowlist change at its next connection, which comes within 24 hours. A tunnel that still works right after an allowlist edit has therefore not yet proved that the edit is correct.
5. **Watch for the two failure signs.** A missing address makes setup fail with 403, or makes the tunnel client log `HTTP 403 Forbidden`.